"iOS Common Issues", the Zoom Meeting SDK troubleshooting guide in the Zoom plugin of Anthropic's knowledge-work-plugins repository, addresses delegate callbacks that are missing or late on iOS. Its advice has two parts. Delegates should be registered before the app invokes join or start. The developer should also verify that lifecycle transitions do not deallocate the coordinator or service objects.